**A rejected request after the tool loop hits its cap**

Diego added a fallback to his schematic-reading bot: when the loop ends without text, he appends Claude's last message to the history and asks for a final answer. The API now rejects that request whenever the loop has hit its limit.

His history holds the same tool calls twice. When the iteration budget (`max_iterations`) of the Python SDK's beta `tool_runner` runs out, the runner has already appended the final assistant message and its tool results. Appending the message again duplicates its tool calls, and the API rejects the transcript. The Claude Cookbook zoom-tool recipe avoids this with a role check, where `final` comes from `runner.until_done()`:

```python
snapshot = {}
runner.set_messages_params(lambda params, _out=snapshot: (_out.update(params), params)[1])
transcript = list(snapshot["messages"])
if not (transcript and transcript[-1]["role"] == "user"):
    transcript.append({"role": "assistant", "content": final.content})
```

`final.content` is added only if the last message's role is not `user`. Diego then appends his wrap-up request.